An organization wants Claude to be used only during working hours, or only with models on an approved list, or under restrictions that apply to a particular project. Each of these is a rule that its AI security server, an HTTPS service operated by the organization or its security vendor, can apply by returning allow or deny before the model runs. A server used this way is a policy engine, one of the use cases for Inference hooks in Claude Enterprise.